A logistics coordinator has an afternoon to repair a shipping-summary skill that lost a head-to-head test. He suspects several flaws but cannot tell which ones mattered, and he does not want a fix that helps only this one test case.

The skill-creator plugin's Post-hoc Analyzer, which studies both skills and their transcripts after a blind comparison, has guidelines aimed at this problem. Claude is told to prioritize by impact, asking which changes would most likely have changed the outcome. It is told to consider causation: did a weakness in the skill actually cause the worse output, or was it incidental? It is also told to think about generalization, asking whether an improvement would help on other evals too.

A fourth guideline governs tone. Claude is to stay objective, analyzing what happened without editorializing.